The `--full` and `--redo <section>` options of the cold-start-interview skill let a supervising attorney go beyond a quick start in Anthropic's legal-clinic plugin (claude-for-legal repository). The first runs the whole setup interview and can be used at any time. The second redoes a single part of it.

```
/legal-clinic:cold-start-interview --full
/legal-clinic:cold-start-interview --redo <section>
```